**Briefing: seeing what a process does under Anthropic Sandbox Runtime**

Anthropic Sandbox Runtime (srt) is a beta research preview developed for Claude Code. This briefing covers two kinds of visibility: into operations the sandbox blocks on macOS, and into network traffic.

**Blocked operations on macOS.** srt taps into the system's sandbox violation log store, which delivers real-time notifications describing what a process attempted and why it was blocked. Claude Code relies on the same mechanism for its violation detection. To watch violations as they happen, run:

```bash
log stream --predicate 'process == "sandbox-exec"' --style syslog
```

**Allowed traffic.** A violation log reports denials, but data can also leave through a domain that was permitted. The srt README flags this as an important security consideration: domain allowlists may still leave exfiltration vectors. Its example is `github.com`, where access lets a process push to any repository.

**The remedy the README describes.** Under the heading "Bring Your Own Proxy", it explains that the sandbox can use your own proxy in place of the built-in ones. Three capabilities follow: traffic inspection and modification with a tool such as mitmproxy, custom filtering rules that go beyond simple domain allowlists, and audit logging of all network requests.

```bash
mitmproxy -s custom_filter.py --listen-port 8888
```

Given proper certificate setup, a custom MITM (man-in-the-middle) proxy can inspect and filter specific API calls, which addresses the `github.com` case.

**Status.** The README notes that custom proxy configuration is not yet supported in the new configuration format and says the feature will be added in a future release.